**The life of a Bedrock memory store, as its Terraform attributes record it**

The Anthropic Terraform provider (public beta) manages containers for agent memories on Amazon Bedrock through `anthropic_beta_bedrock_memory_store`. Each stage of a store's life fixes or changes certain attributes.

**Creation.** `created_at` records the moment. `created_by` records the caller, with nested types for an IAM user (`iam_user_actor`: `arn`, `iam_user_id`), a person (`person_actor`: the identity provider in `issuer` and the `subject` there), an IAM role (`role_actor`: `arn`, `role_id`) and the root user (`root_user_actor`: `arn`). If no creator was recorded, the attribute is null. The `backend`, meaning where memories are kept, is also settled now. An omitted or null value means `{"type": "managed"}`, and the nested schema of an explicit `backend` requires `managed`.

**Adoption.** A store that already exists can be brought under Terraform by its ID:

```shell
terraform import anthropic_beta_bedrock_memory_store.example_beta_bedrock_memory_store '<memory_store_id>'
```

**Use.** The owner can keep string key-value pairs for their own purposes in `metadata`, up to 16 pairs, with keys no longer than 64 characters and values no longer than 512. `updated_at` shows when the store was last changed, and `archived_at` remains null.

**Archiving.** `archived_at` takes the time at which the store was archived. Archiving also sets `updated_at`, though only the first time.

**Replacement.** `backend` can't be updated in place. Configuring a different value makes Terraform destroy the resource and create it again, which deletes the store. Terraform refuses to do so until `deletion_protection`, which defaults to `true`, has been set to `false` and that change applied.